On Monday morning an on-call engineer at a travel company finds that a pipeline can no longer trade its identity token for Anthropic access. She wants to learn whether someone retired the login over the weekend, and who.

The `anthropic_federation_rule` data source in the Anthropic Terraform provider (public beta) can tell her. A federation rule binds an external OIDC identity to Anthropic, and if its `archived_at` attribute is set, the rule is archived and rejects token exchange. `archived_by_actor_id` names the actor that archived it. The data source also exposes `created_at`, `updated_at`, `created_by_actor_id` and `updated_by_actor_id`. All three actor attributes hold tagged IDs prefixed `user_` or `svac_`.

```hcl
output "archive_state" {
  value = {
    when = data.anthropic_federation_rule.pipeline.archived_at
    who  = data.anthropic_federation_rule.pipeline.archived_by_actor_id
  }
}
```

If she searches with `find_one_by`, `include_archived` must be true, because it defaults to false.